On Daniel's workstation, several local services run all day, and he keeps a list of which port belongs to which. He is about to try the chat example from the anthropics/claude-agent-sdk-demos repository and wants to add its server side to that list, along with a note on what it is built with.

In the Simple Chat App, a demo built on the Claude Agent SDK, the backend uses Express + WebSocket and runs on http://localhost:3001. It starts when Daniel runs:

```bash
npm run dev
```

His entry for port 3001 should therefore read "Simple Chat App backend, Express + WebSocket." The same command also starts the frontend, built with Vite + React, on http://localhost:5173. That second address, not the backend's, is the one he opens in the browser to use the app.